A company that sells a contract-drafting assistant to law firms serves Claude through Amazon Bedrock and is onboarding a new firm to Enterprise Frontier Safeguards (EFS), which keeps retained prompts and responses in customer-controlled storage. The firm's bucket and key are ready, and the engineer is looking for an account-wide setting to register them.

The bucket and key belong on the end customer's own Bedrock project. A platform saves them once per project and does not save them on its AWS account. The command takes the key's ARN, the bucket's ARN, and the ID of the account that owns the bucket:

```bash
aws bedrock put-project-data-retention-storage \
  --project-identifier "$PROJECT_ID" \
  --model-provider anthropic \
  --storage-destination customer_managed \
  --storage-configuration "kmsKeyArn=arn:aws:kms:us-east-1:111122223333:key/1234abcd-12ab-34cd-56ef-1234567890ab,s3BucketArn=arn:aws:s3:::amzn-s3-demo-bucket,s3BucketOwner=111122223333" \
  --region us-east-1
```

`PROJECT_ID` is the ID that AWS returned when the firm's project was created. The next firm's project gets its own run of the command.